A bioinformatician stored two secrets in the standalone Claude Science app: an API key for a database and a password for a core facility's portal. Neither shows up after the move to Claude.

Saved credentials don't come over, and what he can do depends on the site. If a plugin lists the site, he can save the API key again in Claude; on Team and Enterprise, the admin has to turn this on first. One trap: Claude doesn't use the key while that site is in his allowed websites, which can explain why a saved key seems ignored.

The portal password is different. Passwords, and API keys for sites that no plugin lists, aren't available in Claude yet. Some services let him sign in instead.